Hiro uses Claude Code on a Windows laptop and has written a PowerShell script, `plain-display.ps1`, that cleans up Claude's replies. He needs it to run automatically without slowing the display.

He should register it as a MessageDisplay command hook, which Claude Code runs on each batch of reply text as it streams:

```json
{
  "hooks": {
    "MessageDisplay": [
      {
        "hooks": [
          {
            "type": "command",
            "command": "powershell.exe",
            "args": [
              "-NoProfile",
              "-ExecutionPolicy",
              "Bypass",
              "-File",
              "${CLAUDE_PROJECT_DIR}/.claude/hooks/plain-display.ps1"
            ]
          }
        ]
      }
    ]
  }
}
```

`-ExecutionPolicy Bypass` allows PowerShell to run the local script file, unless Group Policy blocks it. `-NoProfile` keeps his PowerShell profile from loading, so the hook starts quickly. Speed matters here because, in the terminal, Claude Code waits for the hook to return before displaying each batch. The script belongs in `.claude/hooks/` in his project.